**Q: I have a Go function that summarizes issues with Claude. I want an OpenTelemetry span for the whole function with the Anthropic SDK call underneath it. What does the code look like?**

Start a span from a tracer, defer its end, and give the context that `Start` returns to the Anthropic Go SDK:

```go
ctx, span := otel.Tracer("my-service").Start(ctx, "summarize_issues")
defer span.End()

message, err := client.Messages.New(ctx, params)
```

`"my-service"` names the tracer and `"summarize_issues"` names your span. The `ctx` handed to `client.Messages.New` needs to be the one that came back from `Start`. With that, your `summarize_issues` span contains the SDK's span, and the SDK's span in turn contains the Claude API span.